**Credential error types in the Anthropic TypeScript SDK**

`AnthropicError`, `WorkloadIdentityError` and `APIConnectionError` each cover a different credential failure in `@anthropic-ai/sdk`, according to the CLAUDE.md contributor guide of the anthropics/anthropic-sdk-typescript repository. `AnthropicError` is thrown when credentials, a workspace ID or a project can't be resolved from the options and the environment. `WorkloadIdentityError` is thrown when the token endpoint refuses a token exchange. `APIConnectionError` is thrown when a token exchange loses its connection, which is the same error that any other request gets in that situation.